The widest score gap, 6.1 points, came at `high` effort and with a 21% lower cost. The biggest saving, 37%, came at `medium`, along with 3.8 more points. At `low`, the gain was 3.6 points for 32% less. All three results are from Anthropic's internal defect-search benchmark, and they measure Claude Fable 5.2 running alone against Claude Fable 5.1 running alone.